**`running`, `completed`, `failed`: the three `status` values**

`running`, `completed` and `failed` are the only values that `status` accepts on a Claude API `tool_result` block, the block that returns a tool's output to Claude.

- `running` leaves the call open for more results, which is how async tools work.
- `completed` ends the call. Omitting both `status` and `is_error` has the same meaning.
- `failed` ends the call with an error and is equivalent to `is_error: true`.

One block can't carry `status` and `is_error` together.